**Step by Step: How a Communication Becomes a Licensed Contribution Under the claude-code-playground CLA v2.2**

The Individual Contributor License Agreement (CLA) v2.2 for the claude-code-playground project can be read as a sequence that a piece of work passes through. The project's README says outside contributions are not being accepted yet, so these steps describe what the agreement's text provides.

1. **The work is authored.** It has to be an original work of authorship. A change or addition to an existing work is included.
2. **The work is sent.** "Submitted" covers any form of electronic, verbal, or written communication to Anthropic, PBC or its representatives. Mailing lists, source code control systems, and issue trackers run by or for the company to discuss and improve its products are among the channels covered.
3. **Intent and marking are checked.** A "Contribution" is work intentionally submitted for inclusion in, or documentation of, any product that Anthropic, PBC owns or manages, called the "Work." Communication falls outside the definition if the contributor conspicuously marks it "Not a Contribution" or otherwise designates it that way in writing.
4. **The copyright license applies.** Under section 2, Anthropic, PBC and recipients of software it distributes may reproduce, prepare derivative works of, publicly display, publicly perform, sublicense, and distribute the contribution and its derivative works. That license is perpetual, worldwide, non-exclusive, no-charge, royalty-free, and irrevocable.
5. **The company's promise applies.** Anthropic, PBC shall not use the contribution contrary to the public benefit, or inconsistently with the bylaws it had in effect at the time of the contribution.

Later submissions follow the same path, because the terms cover future contributions as well as present ones.